A developer at a logistics company uploads a new version of a route-planning plugin and writes a script to decide whether it is safe to hand to dispatchers. She needs one clear rule for when a version is held back.

In the Plugins API on Claude Platform, that rule comes from the version's content scan, reported in `content_scan`. Only `pass` and `warn` let a version through, and any other result blocks it. A scan can also sit at `processing`, so she sets a time limit of her own, such as 15 minutes. A version still `processing` at that limit goes into the same troubleshooting as a blocked one.

Results can differ between reads. If a later read of the version shows something new, the script should act on that newer result and drop the earlier one.